Every Monday a rates strategist must bring trade ideas about the shape of interest rates across maturities. She likes to compare swap rates with government yields and inflation, and building that comparison by hand takes much of her morning.

The LSEG Financial Analytics Plugin, a partner-built plugin in Anthropic's `anthropics/financial-services` repository, has a command for it. `/analyze-swap-curve` analyzes the swap curve with government and inflation overlays for curve trade ideas, which is the same three-way comparison she makes manually. The plugin's `swap-curve-strategy` skill supplies the domain knowledge, covering swap curve construction, curve trades and real rate analysis. Like the plugin's other commands, `/analyze-swap-curve` orchestrates 4-5 of LSEG's analytics tools instead of leaving her to call each one. She needs valid LSEG MCP Server credentials and the relevant LSEG data entitlements to run it.